Nobody on the team remembers everything that an airline's crew-scheduling assistant does to its conversation history, since several engineers have patched it. The code assembles the `messages` array by hand, and the plan is to send live traffic to Claude Fable 5.2 next week.

Guessing is unnecessary, because Anthropic provides a test for prefix check failures. The prefix check on Claude Fable 5.2 returns a 400 error when a request sends thinking blocks back after `system`, `tools` or earlier messages were altered. Running the test against `claude-fable-5-2` reveals where the code edits earlier turns, and the time to run it is before production traffic switches over.

This step belongs in the migration whether the assistant currently uses Claude Fable 5 or Claude Opus 5.5.